A student learning about certificates reads through the tests of the Anthropic Sandbox Runtime (the anthropics/sandbox-runtime repository) and notices three extra lines at the end of the openssl command that creates the test certificate authority. Could they be dropped to make the command shorter?

They have a job to do. The command for the tlsTerminate test fixture CA, the test-only self-signed authority stored as `ca.crt` and `ca.key` in `test/fixtures/tls-terminate/`, ends with:

```sh
  -addext 'basicConstraints=critical,CA:TRUE' \
  -addext 'keyUsage=critical,keyCertSign,cRLSign' \
  -addext 'subjectKeyIdentifier=hash'
```

According to the fixture's README, these `-addext` lines make it a v3 certificate with basicConstraints and a subject key identifier (SKI). That matters for one test in particular: `mitm-leaf.test.ts` runs `openssl verify -x509_strict`, and the extensions are there so that this check accepts the fixture as an issuer, meaning the certificate that signs another one. The student keeps all three lines when regenerating the files.